An engineer new to Claude Code has typed only three short messages, and he assumes that those messages are all the model has in view. He asks a colleague how much the model can keep in front of it and what counts toward that limit.

The limit is the context window, which is everything the model can "see" at once when generating its next response. According to Anthropic's April 15, 2026 guide to session management, Claude Code has a context window of one million tokens.

His typed messages are only one part of what fills it. The window includes the system prompt, the conversation so far, every tool call and its output, and every file that has been read. Each file Claude opened while handling his three requests therefore sits in the same window, along with the output of each tool call.